**Once Claude Cowork has listed everything a founder handles, the Founder's Playbook just splits it into "automate" and "keep doing it yourself," right?**

No, there are three categories, and the middle one is what your version leaves out. For startups in the Launch stage, Anthropic's Founder's Playbook recommends having Claude Cowork sort the founder's audit of recurring tasks, decisions and memory-dependent workflows into these groups: what can be automated entirely, what needs a human but not necessarily the founder, and what genuinely requires founder judgment. The second group covers work that a person still has to do, though it can be someone other than the founder. Only the third group has to stay on the founder's desk.